**Activity Feed events for Claude Tag changes**

The Activity Feed receives events when Claude Tag, Claude's teammate role in Slack, is changed through the Claude Tag API. A script that updates a channel's settings through this API does more than alter the configuration, because the change also records events. The Claude Tag API is a beta available only to Claude Enterprise organizations, and making changes with it requires an Enterprise Admin API key that has the `write:claude_tag` scope in addition to `read:claude_tag`.